**How long does a Claude message thread stick around?**

*My users sometimes wander off for an afternoon and come back. Can I count on the thread being there so I don't have to save chat history myself?*

Keep your own copy. A message thread, the beta Messages API feature (header `message-threads-2026-08-12`) that holds a conversation on the server, is deleted no more than 1 hour after its last use. That deletion covers the conversation, system prompt and tools. The hour is an upper limit, counted from the last use and not from creation. When the API can't continue a thread, a continue request returns a 404 error with the code `thread_not_found`. Recover by sending the full conversation, new messages included, in a new request with `"thread": {"type": "create"}`, `system` and `tools`.